**Putting a client's work on hold**

An event planner, Luc, learns that a client's conference is postponed. Several timed Claude jobs belong to that client's project, and he wants them all quiet for a month.

In Claude Desktop on third-party (3P) 20.3155.0 or later, a user can pause a project that has a project chat. The project's scheduled tasks, which are prompts saved with a schedule, then don't run until the user resumes the project. Each task's **History** says that the project was paused, which explains the gap later.

One-time tasks need a look when Luc resumes. A one-time task that was due more than a day earlier is turned off and doesn't run. A single vendor follow-up that came due in the second week of the pause is therefore switched off when he resumes at the end of the month.